A user profile is what Anthropic approves when a platform onboards a customer to Enterprise Frontier Safeguards (EFS) on Claude Platform. The platform creates one per customer and marks it as eligible, since appearing on Anthropic's eligibility list grants no EFS approval by itself. The user profile ID is then stored with the platform's customer record. One exception changes the count: a customer who serves Claude to their own customers gets two user profiles.